**I denied `mcp__claude-code-remote`, yet some cloud sessions still have the tools. Isn't one rule enough?**

One rule isn't enough. Anthropic's control plane registers its Claude Code Remote MCP server under one of three names, depending on how the session was created, and Claude Code matches a rule's name exactly, case included. To turn off the whole server, including in self-hosted environments (public beta, Team and Enterprise plans), write a server-level deny rule for each name:

```json
{
  "permissions": {
    "deny": [
      "mcp__Claude_Code_Remote",
      "mcp__claude-code-remote",
      "mcp__bf7c680d-5fdc-5ef4-b4a0-abadb619bf0a"
    ]
  }
}
```

Because these rules name the whole server, they also cover any tools it gains later.